**How to Run the Preserved-Thinking Migration Scripts**

Preserved thinking is a Claude API check, on models such as Claude Fable 5.1 and Opus 5.5+, that a replayed `thinking` block still matches the system prompt, tools and earlier messages that produced it. The Claude API skill's migration workflow supplies two scripts for finding mismatches in an existing harness, the code that builds each request. Both sit under `shared/preserved-thinking-migration/`, run on Python 3 and have no dependencies to install. Prefix the skill's base directory to their paths and run them from your project directory, so that relative capture paths resolve there.

1. **Prove the check is running.** Run `drop_block_probe.py` with `--self-test`. It sends three requests, and a non-zero exit code tells you the check is not running.
2. **Search the code.** Give `prefix_diff.py` the `--scan` option to grep your repository for the patterns that commonly edit earlier content.
3. **Compare captured requests.** `prefix_diff.py` diffs each request body against the next one, looking at the parts the check compares, and it labels differences in the API's own vocabulary.
4. **Measure the loss.** `drop_block_probe.py` replays a captured conversation with the controls on. It records what the API dropped and the reason, for each turn and for the conversation as a whole.
5. **Assign tiers.** Place every cause on the scale of 0 (not an edit), 1 (accidental), 2 (fixable), 3 (recurring) or 4 (stop). Causes at 2 or below need a single fix. Measure those at 3 and 4 before you decide, because they return in every conversation that reaches them.

Credentials are required only for the probe's live modes, and neither script writes them to its output.